**Walk me through one on-demand compaction, start to finish?**

*Claude API. Just the sequence, please.*

Compaction on demand is a beta feature in which Claude summarizes older turns on the server when your application asks. One round has three steps.

1. Pick the moment. Your application decides when a summary is needed.
2. Send a request that carries the `compact-2026-09-04` beta header and the top-level `compaction` parameter.
3. Take the block that comes back and put it first in `messages`, in place of the messages it summarizes. Those messages are removed from what you send afterward.

Later requests continue from that block. The exception to know before building: compaction on demand is not available with message threads.